**Migration note: moving fast mode traffic from Claude Opus 5 to Claude Opus 5.5**

Switching these two models changes more than the model ID, because their fast mode (faster output at premium pricing) is at different release stages.

*Before the switch.* Claude Opus 5 stands alone as the one model with fast mode in research preview; every other listed fast mode model is marked available. The preview exists on the Claude API, for the Messages API and for Managed Agents, and neither Google Cloud platform nor Microsoft Foundry lists it. Access is arranged through your account manager. A Messages API call then needs two things together: `speed: "fast"` and the `fast-mode-2026-02-01` beta header.

*After the switch.* Beta headers unlock experimental features and new model capabilities that have not yet joined the standard API. The fast mode header is required for exactly one pairing, Claude Opus 5 with the Messages API, so a Claude Opus 5.5 request does without it. In the Python SDK on the Claude API:

```python
client = anthropic.Anthropic()

response = client.messages.create(
    model="claude-opus-5-5",
    max_tokens=1024,
    speed="fast",
    messages=[{"role": "user", "content": "Draft release notes for this diff"}],
)

print(response.usage.speed)  # "fast" or "standard"
```

*Where the traffic can now go.* Claude Opus 5.5 reaches more platforms than Claude Opus 5 does:

| Platform | Claude Opus 5.5 fast mode |
| --- | --- |
| Claude API | Messages API, Managed Agents |
| Claude Models on Google Cloud (Anthropic managed) | Messages API, Managed Agents |
| Microsoft Foundry (hosted on Azure) | Messages API |
| Claude Models on Google Cloud (Google managed) | Not listed |
| Microsoft Foundry (hosted on Anthropic) | Not listed |

The Python example does not carry over to Microsoft Foundry unchanged, since Foundry requests go to a deployment of the fast mode model and omit `speed`.